**On the Claude API I generated an environment key and ran `ant beta:worker poll`. A teammate says those steps disappear on Google Cloud. What replaces them?**

A worker that you write yourself. For Claude Managed Agents self-hosted sandboxes (beta) on Claude Models on Google Cloud (Anthropic managed), you don't run a prebuilt worker. Your own process calls the Environments Work endpoints directly and authenticates with Google Cloud credentials. Start it and give it the environment ID.

That removes three setup steps: generating an environment key, installing the `ant` CLI on the worker host, and starting the `ant` worker there.

Your own machine is a separate matter. You still need the `ant` CLI or the SDK on it to create sessions and read queue stats, and those calls use the platform's credentials instead of a Claude API key.